**Q: Upgraded Max → Ultra through Google Play. My coworker upgraded too and seems to be ahead of me on the $200 API credit. Is mine broken?**

Probably not, because Google Play subscriptions follow a slower schedule. In the standard case, moving from Claude Max to Ultra gives you prorated Claude API credits right away, followed by $200 USD each billing cycle in the linked Claude Console organization. When the subscription runs through Google Play, the $200 USD credit arrives later, by your next renewal at the latest.

To check what has landed, look at the **Promotional credits** section of the Console's Billing page, `platform.claude.com/spending/billing`, which shows the amount and its expiry date.